With the read timeouts of the model gateway and its proxies raised to match `limits.model_call_timeout`, and with the `gateway` provider in use, one task is left before a self-hosted Claude Managed Agents server stops streaming model replies. Change the provider's `streaming` setting and apply the change. The full name of that setting is `inference.gateway.streaming`, and its value should be `false`.